A beekeeping supply cooperative uses a small bot that posts a message whenever a vendor ships a new version of something. Its developer wants the bot to cover the software that links Claude to the cooperative's stock tools, but doesn't know which names to enter.

That software is the tunnel stack for MCP tunnels in Claude Enterprise, and the bot needs three entries:

- `tunnel`, the Helm chart
- `tunnel-gateway`, the proxy image
- `tunnel-client`, the tunnel client image

Every release lists a version and a `sha256` digest for each of the three, so an entry needs both fields. The release itself is listed under its chart version. In release 3.0.0 (December 15, 2026), the versions were `3.0.0` for `tunnel`, `v1.0.0` for `tunnel-gateway` and `v0.4.9` for `tunnel-client`.